An IT coordinator at an architecture firm has been told to move the firm's Claude Enterprise data onto an encryption key kept in the firm's cloud account. She isn't sure whom to contact first or who in the firm does the setup.

The feature she needs is customer-managed encryption keys (CMEK), open to eligible Claude Enterprise organizations, and getting it takes three steps in order. First, the firm asks its Anthropic account team for access. Next, Anthropic enables CMEK for the organization. After that, the organization's Owner or Primary Owner connects a key. If the coordinator holds neither role, she needs to bring in someone who does for the last step. Timing matters too, since only content stored after the key is connected is encrypted with it.